**Managed hook warning in `claude -p` (Claude Code 2.1.348)**

`claude -p` gained a new warning in Claude Code 2.1.348. The warning is written to stderr when the run continues even though a managed hook couldn't run, timed out or returned invalid JSON. Windows has a narrower condition: there the warning appears only with text output in a terminal.